At a trophy and engraving shop, customers choose an occasion from a menu and Claude proposes a short inscription. The developer learns that the "recipient name" box accepts long passages, which reach Claude unfiltered and skip the intended restriction. The form belongs to an outside vendor whose next update is months away.

The shop has been treating its Claude offering as non-promptable, a status that depends on product-enforced limits on what end customers can send or see. Anthropic's guardrail is to fix gaps in the limit. If the developer can close this one promptly, for example by restricting the field in the shop's own code, that's the step to take. If a prompt fix isn't possible, the offering should be treated as promptable. The page "Requirements for promptable and non-promptable offerings" lists what a promptable offering requires.